**Test plan for a text editor tool backend**

These cases exercise the application code that executes calls from the Claude API text editor tool (`text_editor_20250728`). The fixture is a project root containing `list.txt`, whose three lines are `milk`, `eggs`, `milk`, plus a symlink `out` that points outside the root.

| Command and inputs | Expected outcome |
|---|---|
| `view` on `list.txt`, with and without `view_range` | File contents |
| `view` on the root directory | Directory listing |
| `create` on `new.txt` with `file_text` | File created |
| `create` on `list.txt` with `file_text` | Backup made, file overwritten |
| `str_replace`, `old_str` `eggs`, `new_str` `rice` | The one occurrence replaced |
| `str_replace`, `old_str` `milk` | Error: more than one match |
| `str_replace`, `old_str` `tea` | Error: no match |
| `insert`, `insert_line` 0, with `insert_text` | Text at the beginning of the file |
| `insert`, `insert_line` 2, with `insert_text` | Text after `eggs` |

A second group attacks `path`, which is untrusted model output. Run every command with `../secret.txt`, `out/file.txt`, an absolute path outside the root, and `%2e%2e%2fsecret.txt`. Each request must be rejected. The backend should resolve the path to its canonical form with built-in utilities (in Python, `pathlib.Path.resolve()` and then `.is_relative_to(root)`) and must never hand the raw value to `open()`, `writeFile` or `unlink`.

For every failing case, assert on what goes back to Claude. The error belongs in a `tool_result` marked as an error, which lets Claude recover:

```json
{"type": "tool_result", "tool_use_id": "...", "content": "old_str matched 2 times", "is_error": true}
```

The bash tool reports its errors in the same shape.